# Asymmetric costs and the rule "When in doubt, escalate"

Anthropic's claude-for-legal repository includes a commercial-legal plugin for in-house contracts teams. Its escalation-flagger skill decides whether a contract issue needs a more senior approver, and it can get that wrong in two ways.

The skill prices the two errors differently. An unnecessary escalation costs about 30 seconds of the approver's time: the approver reads the message, says "fine, proceed," and the record shows that they saw it. A missed escalation means signing a term nobody approved, which the skill calls "a one-way door." Because those costs are not symmetric, its rule is **"When in doubt, escalate."**

The rule shapes how terms are sorted. A term clearly within the playbook's fallback range, meaning the alternatives the team has documented, stays with the reviewer. A term clearly beyond that range, or one on the automatic-escalation list, goes up. The third category covers terms that are ambiguous, novel, or inside the range only by a stretched argument; these go up too, with an explicit note about the uncertainty.

One objection is that frequent escalation might train approvers to skim. The skill tells Claude not to suppress an escalation on that ground. It treats skimming as an approver-experience problem, which the attorney solves by adjusting thresholds in the playbook, and not one the skill solves by making its own subjective call on an uncertain term.

That answer fits where the calibration is kept. It sits outside the skill, in the team's practice profile at `~/.claude/plugins/config/claude-for-legal/commercial-legal/CLAUDE.md`, where Claude is told to check the playbook's stated position, its fallbacks and its "automatic escalation regardless of dollar value" list.